The Complete Migration Example in the plugin-dev toolkit's hook migration guide (anthropics/claude-plugins-official) follows a sample Claude Code plugin named `my-plugin`. Its `hooks/hooks.json` is switched to prompt hooks, which an LLM evaluates, and its three old scripts move from `scripts/` into `scripts/archive/`. Deleting them is the alternative. The layout after migration is:

```
my-plugin/
├── .claude-plugin/plugin.json
├── hooks/hooks.json      # Now uses prompt hooks
└── scripts/              # Archive or delete
    └── archive/
        ├── validate-bash.sh
        ├── validate-write.sh
        └── check-tests.sh
```